Write access without read access is how Transcripts are handled by one of Anthropic's seven IAM roles in customer-owned storage on Amazon S3, a part of the Enterprise Frontier Safeguards beta. The role stores Transcripts under the bucket's `transcripts/` prefix, and listing or permanently deleting their versions is allowed. Reading a Transcript is not, even though the role has `kms:Decrypt` along with `kms:GenerateDataKey` on the bucket's KMS key. Look for the role name that ends in `transcripts`.